Pyvar Credit Risk is a plugin listed in the Claude plugin marketplace on claude.com. Its listing describes 55 functions for credit-risk work. They span PD/LGD/EAD (probability of default, loss given default and exposure at default), IRB/SA (internal ratings-based and standardised approaches to capital), the full XVA suite of valuation adjustments, IFRS 9 ECL (expected credit loss), CDS (credit default swaps), SA-CCR (the standardised approach for counterparty credit risk) and scoring.